**Q: I'm new to Zoom on React Native. What does the code to kick off a meeting as the host actually look like?**

The Zoom partner-built plugin in Anthropic's knowledge-work-plugins GitHub repository has a React Native Meeting SDK "start meeting" example. It imports the `useZoom` hook from `@zoom/meetingsdk-react-native`, calls it to get an instance, and awaits `startMeeting` with three fields:

```tsx
import { useZoom } from '@zoom/meetingsdk-react-native';

const zoom = useZoom();

await zoom.startMeeting({
  userName: 'host-name',
  meetingNumber: '123456789',
  zoomAccessToken: '<ZAK>',
});
```

All three values are placeholders. Replace `'host-name'` with your host's name, `'123456789'` with your meeting number, and `'<ZAK>'` with a real ZAK, the token that goes in `zoomAccessToken`. The meeting number appears as a quoted string in the example.